A conference-planning tool gives Claude its own custom tools plus control of a web browser for checking hotel pages. The routing code must tell web actions apart from the rest and work out which action is wanted.

With browser use on the Claude API (`browser_toolset_20260801`), each call is a `tool_use` block carrying `"toolset_name": "browser"`. Its `name` is the member tool being invoked, for example `navigate`, `read_page`, `left_click`, `type` or `screenshot`. The identifying fields of a page-reading call look like this:

```json
{"type": "tool_use", "name": "read_page", "toolset_name": "browser"}
```

The block's `input` contains only that member's parameters. The router can therefore check `toolset_name` first, dispatch on `name`, and pass `input` to the matching handler. Supported models are Claude Opus 4.8 and later, Sonnet 5 and later, Haiku 5.5, and Fable and Mythos models; Managed Agents doesn't offer the tool.